**Self-managed and Anthropic-managed seat tiers**

Self-managed seat tiers and Anthropic-managed seat tiers are paid for differently in Claude for Government. Usage on a self-managed seat tier draws directly from the balance of the billing account, the pool of dollar credit that Anthropic sets up for the tenant. Usage on an Anthropic-managed seat tier is covered by the seat price and is not drawn from that balance.